`toolset.pending_host_approvals()` in `merchant_agent_sdk`, the Claude Agent SDK runtime for the merchant agent in anthropics/commerce-agents, returns changes that are staged and carry no approval mark yet. The host shows each one to the operator on its own surface. On approval it calls `host_approve`, asks the agent to apply the change, and calls `host_clear` after that turn returns.

```python
for change in toolset.pending_host_approvals():
    if operator_approved(change):                # your surface
        toolset.host_approve(change.change_id)   # then ask the agent to apply it
        ...
        toolset.host_clear(change.change_id)     # once that turn returns
```